**The webhook subscription `id` (MCP Events extension)**

The `id` in an `events/subscribe` response is a handle that the server derives for a webhook subscription, as defined in SEP-3415, the Model Context Protocol Events extension (created 2026-10-05, Final). It is deterministic over `(principal, delivery.url, name, arguments)` and stays the same across refreshes and server restarts. The client neither generates nor sends it. Every webhook POST carries it in the `X-MCP-Subscription-Id` header so that the receiver can route deliveries. An example value is `sub_a3f1c8e2b0d49f7e`.